**Is Claude's feedback analysis representative of all users?**

*If Claude read every comment we have, the top themes must reflect what our whole user base thinks, right?*

Not necessarily. Claude tells you what is in the data, but judging whether the sample represents your actual user base is your job. Feedback can form an echo chamber, in which some groups are heard more than others. Power users may leave more feedback than typical users. Enterprise customers have dedicated account managers who channel their complaints. In NPS surveys, promoters write thoughtful comments while detractors just pick a number. To check for skew, ask Claude: "What's the breakdown of feedback by user segment? Are we over-indexed on hearing from any particular group?"